A seller who wants to run a Horoshop (Хорошоп) online store through a chat conversation, while keeping approval over every change, can find a plugin for this in the Claude marketplace. Its listing describes managing the store from chat and says that the seller signs off on each change. The plugin is called Store Manager for Horoshop by MakeBox, and its marketplace page offers an "Add to Claude" button.